Students using a math-homework helper can open a "show the reasoning" panel. On Claude Haiku 5.5 the panel is blank, and when the developer adds the token allowance for reasoning that worked on Claude Haiku 4.5, the request returns a 400 error.

Claude Haiku 5.5, released October 7, 2026, uses adaptive thinking together with the effort parameter, and adaptive thinking is on by default. Manual extended thinking, the mode configured with `budget_tokens`, can return a 400 error on this model, so that field should be removed.

The blank panel has a separate fix. A Claude Haiku 5.5 response can begin with `thinking` blocks, but their text is omitted unless the request sets `thinking.display` to `"summarized"`. The helper's parser should also stop assuming that the first block of a response is the answer.